**Q: Which header turns on Resumable Messages? And when a turn stops, do I follow the Resumable Messages fix or the usual fix for that feature?**

Resumable Messages is a beta feature of the Claude Platform, and its beta header is `resumption-2026-10-08`. For a request that enables it, the Resumable Messages troubleshooting fixes take priority: they replace the steps that another feature's guidance gives for the same stop. If both describe the stop you are looking at, use the Resumable Messages version for that request. Since the feature is in beta, it is provided under your agreement with Anthropic, such as the Commercial Terms of Service, and under the Beta Services section of the Service Specific Terms.